Twenty-five dollars is the most that a genealogy site will spend on one family-history report, even when its agent fans out across dozens of archives. During review, a teammate spots that the developer typed `"25"` as the spending limit.

That value means 25 cents. A session budget in Claude Managed Agents (beta) takes its amount as a string in cents, so a $25.00 cap is written `"2500"`. The budget is passed at session creation, shown here with the Python SDK for an existing `agent` and `env`:

```python
session = client.beta.sessions.create(
    agent=agent.id, environment_id=env.id, async_tools={"type": "enabled"},
    budget={"type": "limit", "max_list_cost": {"amount": "2500", "currency": "USD"}},
)
```

The cap also covers workflow runs, which a multiagent coordinator with dynamic workflows enabled can start for jobs with many pieces. If the agent launches a run to read archives in parallel, that run's cost counts toward the same $25.00.